The office manager at a physiotherapy practice has been asked how money in and money out will look over the next three months, month by month. Step 4 of the cash-flow-snapshot skill in Anthropic's Small Business plugin produces that view as a 30/60/90-day forecast, shown in the skill's worked example.

The forecast has three windows: 0–30, 31–60 and 61–90 days. Each row gives expected inflows, expected outflows, the net, and a low and a high figure.

In the illustrative data, the 0–30 day window has USD 22,600 in and USD 22,000 out, for a net of +USD 600, a low of −USD 5,928 and a high of +USD 7,128. The 31–60 day window nets +USD 2,320, and the 61–90 day window shows USD 0 with no low or high.